**Q: What's the point of `data_sources.md` in the inventory-planner skill? I found it while browsing the Small Business plugin.**

A: The inventory-planner skill belongs to Anthropic's Small Business plugin, which is named `small-business` in the GitHub repository anthropics/knowledge-work-plugins. Its reference file `data_sources.md` covers two things. The first is where sales and stock data come from: Shopify, Square, NetSuite or CSV files. The second is what the data must contain before any of the inventory math can be trusted, given as a table of required fields such as SKU, units sold by date and stock on hand. When a required field is missing, the skill asks the owner for it once and remembers the answer.